Diego, a front-end engineer, is building a little status badge for Claude Code and wants it pinned to the top right corner of his panel. In VS Code the badge refuses to move, however he adjusts the offsets.

His add-on is a Claude Code mod, a plugin whose `ui.render` hook returns a tree of elements, and the badge is a `Box`. The Claude Code VS Code extension ignores some element props and draws the element as if they had been left out. On a `Box`, the ignored props are:

- `position`, along with its `top`, `left`, `right`, and `bottom`
- `alignSelf`
- `borderDimColor`
- `hover`

Switching from `position` to `alignSelf` won't help, since that prop is ignored as well. Diego should arrange the tree so that it still reads correctly in VS Code with all of these props absent.